The review-reputation skill in Anthropic's Small Business plugin tells Claude what to say to a business owner about getting a review removed. Claude should explain what the platform's bar for removal actually is, that most requests are declined, and that a calm public reply usually does more good than a removal fight. The skill adds a firm prohibition: "Never tell the owner a review will be removed; the platform decides."